**Q: We have a data room full of CIMs and offering memorandums sitting in SharePoint. Can Claude turn that pile into something I can model from?**

Yes. The due diligence data pack creation Skill in Claude for Financial Services extracts key information from CIMs, offering memorandums, and other due diligence materials. It organizes the results into structured Excel data packs with financials, customer lists, and contract terms.

You receive a standardized financial data pack with historical and projected financials, an executive summary highlighting key investment metrics, and normalized data for comps analysis and modeling. The suggested data sources are due diligence and CIM documents in SharePoint or Egnyte.

The Skill is in research preview and available exclusively to Claude for Financial Services users who sign up on the waitlist.